**`state: "disabled"`**

Setting `state` to `"disabled"` on a Claude API organization webhook endpoint stops deliveries to it. Events that happen while the endpoint is disabled are never delivered, including after it is enabled again.

```json
{"state": "disabled"}
```

This body goes to `POST /v1/organizations/webhooks/{webhook_endpoint_id}` with the header `anthropic-beta: webhooks-2026-10-07`. Organization webhook endpoints are in beta, Anthropic turns them on per organization, and they are not available to organizations with HIPAA readiness enabled.